Intuned, a browser automation platform, used Claude to power data extraction within its cloud platform, according to Anthropic's May 30, 2024 tool use announcement. Co-Founder Faisal Ilaiwi described the company's testing of Claude 3 Haiku with tool use: "After accessing the model and running our benchmarks on it, we realized the quality, speed, and price combination is unmatched."